**Every setting tried, still only a digest**

While debugging a crossword generator built on `claude-sonnet-5-6`, a puzzle studio's programmer notices that some clues fit the grid badly. She wants every step the model took, unedited, so she cycles through each option that controls how the reasoning is shown. None of them produces it.

The option she is changing is `display`, a setting of the thinking feature on the Claude API. No `display` value returns Claude's raw thinking. The text in a thinking block is a summary, written by a different model from the full thinking, and it keeps the key ideas. She can read those summaries for the main reasoning behind a bad clue. Needing the raw thinking is a rare case, and the route to it is not a request setting: she has to contact Anthropic sales at sales@anthropic.com.